Claude Enterprise customers were the audience for a beta that Anthropic announced on August 11, 2026, which brought two products into compliance reporting. Sessions in Claude Cowork on the desktop app, on the web, and on mobile were included, as were Claude Code sessions in the CLI and the desktop app. The interface that received this extended coverage was Claude's Compliance API.